The URL argument of `cma-server-admin login` identifies the self-hosted Claude Managed Agents server that a developer is signing in to from a terminal. It has to take one of two forms: an `https://` URL, or an `http://` URL whose host is `localhost`, `127.0.0.1`, or `::1`. This call meets the rule:

```bash
./cma-server-admin login https://cma.example.com
```

Writing `http://cma.example.com` would not, because that host is not among the three allowed over `http://`.